For Claude Opus 4.7, the Claude API's tool use pricing table shows 675 tokens when `tool_choice` is `auto` or `none` and 804 tokens when it is `any` or `tool`. These numbers measure the tool use system prompt, which the API includes automatically when a request uses `tools`. No other model in the table has a larger count in either column. The figures assume at least one tool and exclude tool definitions, `tool_use` blocks and `tool_result` blocks.